A game studio's automated reviewer used to leave a steady stream of comments on minor bugs. Since the move to Claude Opus 4.8, its comments are accurate but sparse. The prompt still carries lines written for an older model: "only report high-severity issues," "be conservative," and "don't nitpick."

Those lines are the likely cause. Claude Opus 4.8 might obey them more faithfully than earlier models did. It can examine the code to the same depth, identify a bug, and then leave it out after concluding that it falls under the stated bar, which hits lower-severity bugs most. Precision, the fraction of reports that are correct, typically goes up. Measured recall, the fraction of real bugs reported, can drop even though the model's bug-finding ability has improved. The studio should revisit those phrases if it wants the smaller bugs back.